# Briefing for Contributors: Testing and Publishing the Claude Code Feature

**Subject:** the Claude Code CLI feature in Anthropic's GitHub repository anthropics/devcontainer-features.

**Where the work happens.** The feature, which installs the Claude Code CLI, is in `src/claude-code`. Its automated tests sit in the `test` directory of the same repository.

**Tooling.** Building and testing are done with the dev container CLI, a command-line tool found at github.com/devcontainers/cli. Its commands begin with `devcontainer`.

**Running the tests.** The test command names the feature with `-f claude-code` and ends with a dot:

```bash
devcontainer features test -f claude-code .
```

**Publishing.** The repository's README lists this command for publishing the feature:

```bash
devcontainer feature publish -n anthropics/devcontainer-features .
```

**A spelling detail.** As the README writes them, the two commands differ in their second word. The test command uses the plural `features`, while the publish command uses the singular `feature`. The publish command also takes `-n anthropics/devcontainer-features` where the test command takes `-f claude-code`.

**Licensing.** The project uses the MIT License, and its LICENSE file carries the details.